**The Claude desktop app**

The Claude desktop app brings the same Claude chat onto the computer and adds quick entry from anywhere. On Mac, quick entry does more: it also lets the user send screenshots and dictate. The desktop app is one of several places beyond the chat window where the same Claude shows up, each shaped for a different kind of work.